**Q: I heard that Anthropic's work with Pratham stops at the exam-grading tool. True?**

No. Anthropic's customer story on Pratham, an education nonprofit founded in India, described the partnership as already expanding. Beyond the Anytime Testing Machine, Pratham's Claude-powered practice assessment system, the story said that Anthropic would support Pratham's Tech in TaRL initiative. TaRL stands for Teaching at the Right Level, and Tech in TaRL is an AI-powered teacher support system.

A randomized controlled trial was planned for the initiative, covering several thousand students. Both points were forward-looking when the story was published: Anthropic's support for Tech in TaRL was stated as a commitment, and the trial was described as planned.